`JsonSchema` is the derive that a Rust Model Context Protocol (MCP) server built on `rmcp` puts on a tool's output types. Deriving it lets the server advertise the type's shape as the tool's output schema, the JSON Schema that describes the tool's structured results. Each `///` doc comment on a field becomes the description of that property in the schema.

```rust
use rmcp::schemars::{self, JsonSchema};
use serde::Serialize;

#[derive(Debug, Serialize, JsonSchema)]
pub struct Alert {
    /// The kind of weather event.
    event: String,
    /// The area the alert covers.
    area: String,
    /// How severe the event is.
    severity: String,
    /// What is happening.
    description: String,
    /// What people in the area should do.
    instructions: String,
}
```